**I figured one call to `StartLiveTranscription()` covers translated subtitles in Zoom's Windows Meeting SDK, and that's all the Zoom plugin's example does. Right?**

No, the example makes four calls. In the Zoom plugin from Anthropic's `knowledge-work-plugins` repository, starting live transcription with translation uses these `IClosedCaptionController` methods in order: `StartLiveTranscription()` starts the service, `SetMeetingSpokenLanguage(0)` picks English as the spoken language, `SetTranslationLanguage(1)` picks Chinese as the target, and `EnableReceiveSpokenLanguageContent(true)` turns on the original-language content. After each call, the example compares the `SDKError` with `SDKERR_SUCCESS` and logs any failure. In this shortened version, `g_captionController` is the controller pointer and only the first check is written out.

```cpp
SDKError err;
err = g_captionController->StartLiveTranscription();
if (err != SDKERR_SUCCESS) {
    std::cerr << "Failed to start transcription: " << err << std::endl;
}
err = g_captionController->SetMeetingSpokenLanguage(0);                // same check
err = g_captionController->SetTranslationLanguage(1);                  // same check
err = g_captionController->EnableReceiveSpokenLanguageContent(true);   // same check
```